`claude plugin restore-set-aside` is a Claude Code shell command for options and secrets that were set aside. Claude Code sets these aside when your organization replaces a plugin marketplace with another one of the same name. The command either restores them or, with `--discard`, deletes them. It requires Claude Code v2.1.321 or later and takes the plugin's full id:

```bash
claude plugin restore-set-aside <plugin>@<marketplace> [options]
```